**`partial_json` and `snapshot` on InputJsonEvent**

`partial_json` and `snapshot` are the two key properties of an `InputJsonEvent`, the event that delivers tool arguments when a Claude API response is streamed with tool use. `partial_json` holds one chunk of JSON, a part of the tool arguments. `snapshot` holds the cumulative JSON assembled from every chunk received up to that point. The first property is the newest piece alone, and the second is the running total.